A Claude API integration written during the structured outputs beta may still set `output_format` to get schema-conforming responses. When the beta ended on the Claude API on January 29, 2026, a transition period let those users continue sending the beta header. The parameter itself was relocated in that release and now sits as `format` under `output_config`, written `output_config.format`.